# Payhawk and Its Plugin for Claude

Payhawk is a spend management company whose plugin appears in the Claude marketplace at claude.com/marketplace/plugins/payhawk. Its tagline there reads "Ask and act on company spend: cards, invoices, travel". The plugin brings spend management into Claude. A person can ask in everyday wording about expenses, corporate cards, balances, budgets, suppliers or subscriptions and, in the listing's words, "get a clear answer."

## The platform behind the plugin

In its own description, Payhawk is an AI-native spend management platform. It says it orchestrates global money across five areas: Cards, Expenses, Travel, Accounts Payable and Procurement. Two elements make up the offering as Payhawk presents it. One is a global money account that sits on top of a company's ERP, or enterprise resource planning system. The other is a set of agents that enforce rules, policies and budgets on every payment.

The company has its headquarters in London and keeps offices across Europe and the US. Its Claude marketplace listing says that its customers are mid-market and enterprise companies in 33 countries.

## Suppliers and budgets in the plugin

The tagline speaks of both asking and acting, and the finance features show the two together. Through the plugin, a finance team can manage its suppliers and purchase orders, which is work that changes records. The same team can also monitor budgets, balances and upcoming payments, which is a matter of reading the current state of company money.